The `config` argument of `client.beta.environments.create` describes a Claude Managed Agents environment in the Python SDK. In the call below, `"type": "cloud"` selects a cloud environment, and the nested `networking` object has the type `limited` with both `allow_package_managers` and `allow_mcp_servers` set to `True`. The object that comes back has an `id` of the form `env_...`.

```python
environment = client.beta.environments.create(
    name="my-dev-env",
    config={
        "type": "cloud",
        "networking": {"type": "limited", "allow_package_managers": True, "allow_mcp_servers": True},
    },
)
print(environment.id)  # env_...
```